# Modeling project attachments as a TypeScript union

List project attachments, part of the Compliance API for Claude Enterprise organizations, returns entries in two shapes. A discriminated union on `type` makes the compiler insist that both are handled.

```typescript
interface AttachmentBase {
  id: string;
  created_at: string;
  filename: string;
}

interface ProjectFile extends AttachmentBase {
  type: "project_file";
  mime_type: string;
  size_bytes?: number;
  md5?: string;
}

interface ProjectDoc extends AttachmentBase {
  type: "project_doc";
  mime_type: "text/plain";
}

type Attachment = ProjectFile | ProjectDoc;

function contentEndpoint(a: Attachment): string {
  switch (a.type) {
    case "project_file":
      return "Download file content";
    case "project_doc":
      return "Get project document content";
  }
}
```

The field lists follow Anthropic's example response. There, the `project_file` entry `dashboard_mockup_v1.pdf` has `mime_type` `application/pdf` together with `size_bytes` and `md5`. The `project_doc` entry `requirements.md` has neither of those two, only `id`, `created_at`, `filename`, `mime_type` of `text/plain`, and `type`. Marking the two extras optional is a cautious choice, since an example is not a full schema.

`ProjectFile` stands for uploads such as PDFs, images, and spreadsheets. Its `id` stays a plain `string` because two prefixes occur: `claude_file_`, and `claude_proj_file_` for projects in the new projects experience.

`ProjectDoc` can fix its MIME type as a literal, because these documents are always `text/plain`. Their IDs begin with `claude_proj_doc_`. Word files that claude.ai turns into text when they are added to a project belong in this branch, so they are read with Get project document content and not Download file content.

`contentEndpoint` runs once per entry. It switches on `type` and never on the filename extension, because `type` is the field that determines which content endpoint applies.